Gateway address and gateway credential head the checklist for a total failure on a self-hosted Claude Managed Agents server that makes its model calls through a model gateway. Check both as soon as every turn fails. Other causes come after them: the gateway's log might show that it refuses part of the request, or the gateway might refuse streamed calls while streaming is on. Failures that hit only long replies are a separate symptom with separate fixes.